**Four uses of Base44 compared by what each one changes**

Base44 is a Claude-powered platform on which teams build their own internal apps. Four of the uses described in its Claude Marketplace listing can be set side by side according to what gets built and what the team gains or avoids.

| Use | What is built | What the listing says changes |
|---|---|---|
| CRM (customer relationship management) and pipeline management | A sales pipeline that maps to how the team actually works | Reps do not adapt to a generic template |
| Self-service reporting | A dashboard for every department | The department can update it itself |
| HR and people operations | Structured workflows | Email chains are replaced |
| Legacy system replacement | A rebuilt version of an outdated internal tool | No full development cycle is needed |

Two of these uses bring scattered activity together. In the sales case, reps track deals, log activity and see forecasts in one place. In the HR case, onboarding, performance reviews and time-off approvals move out of email, and HR runs the full process in one place, from request to completion.

Reporting differs in that every department gets its own dashboard. Teams connect to their own data and build views around the metrics they actually track.

Legacy system replacement starts from a tool that already exists and has become outdated. Base44's listing says the rebuilt tool gets a modern interface and current integrations.